The Zoom Meeting SDK and Video SDK must be downloaded from the Zoom Marketplace at marketplace.zoom.us after signing in, according to the known-limitations reference of the partner-built Zoom plugin in Anthropic's knowledge-work-plugins repository. The Web npm packages are the exception to this requirement. For native platforms, the reference says, the SDKs are not available on public package managers.